When preparing an IAM identity so that its Amazon Bedrock API key (bearer token) can be used on the `bedrock-mantle` endpoint, plan on granting two permissions. It makes no difference whether the key is short-term or long-term. Calls to Claude in Amazon Bedrock with the token need the identity behind it to have both `bedrock-mantle:CreateInference` and `bedrock-mantle:CallWithBearerToken`.